The `capacity-plan` skill of Anthropic's Operations plugin, in the knowledge-work-plugins repository, gives managers a target utilization of 60-70%, citing management overhead, meetings and 1:1s (one-on-one meetings). On-call and support roles get a lower target of 50-60%, on the grounds that interrupt-driven work is unpredictable. Both ranges fall below the skill's 75-80% target for individual contributors and specialists.